Comparing WordPress forms or popups on the qualified leads they produce calls for measurement, and one skill does it from aggregate reports for a given URL. Along the way it examines CRM-qualified counts, accepted form events, coverage of UTM tracking tags and attribution. The skill is `wordpress-lead-quality-attribution`, included in the Claude marketplace plugin WordPress Lead Generation & CRO - Automations.app.